**Q: I saw CorralData in the Claude marketplace. Is it just for viewing reports, or does it do more?**

It does more than view reports. CorralData appears in the Claude marketplace as a connector, meaning an integration that links Claude to the CorralData analytics platform. Once it is connected, Claude can query your data, build dashboards, and manage boards and data apps. The listing stresses that all of this happens without leaving the conversation, so the querying and the dashboard building take place in the same chat where you ask for them. The marketplace page offers an "Add to Claude" link for setting up the connection.